**Q: In Python, how should I store fixed facts like opening hours and product lists for a Claude support chatbot?**

Keep them in `config.py` as string constants, with the content wrapped in `<static_context>` XML tags. In the Acme Insurance example, `STATIC_GREETINGS_AND_GENERAL` holds the about text, product list, business hours and customer service number. Here it is with the about text left out:

```python
STATIC_GREETINGS_AND_GENERAL = """
<static_context>
Acme Auto Insurance: Your Trusted Companion on the Road

Acme Insurance offers the following products:
- Car insurance
- Electric car insurance
- Two-wheeler insurance

Business hours: Monday-Friday, 9 AM - 5 PM EST
Customer service number: 1-800-123-4567
</static_context>
"""
```

Repeat the pattern for each product's information. The example does so with `STATIC_CAR_INSURANCE` and `STATIC_ELECTRIC_CAR_INSURANCE`, each a separate constant with its own `<static_context>` block.